**Exact beta string for Claude's server-side refusal fallbacks? Rust.**

It is `server-side-fallback-2026-07-01`. This beta feature of the Claude API lets a fallback model take over on the server after a model refuses. In the Rust SDK (the `anthropic` crate), pass the string to `.add_beta(...)` and pair it with the `fallbacks` setter:

```rust
let params = params
    .add_beta("server-side-fallback-2026-07-01")
    .fallbacks(BetaFallbacksParam::Default);
```

Here `params` is the beta `MessageCreateParams`, imported with `BetaFallbacksParam` from `anthropic::types::beta::messages`, and you send it with `client.beta().messages().create(params)`. Both lines are needed, because setting the field does not add the header. On a platform without server-side fallbacks, retry on the fallback model yourself, since the Rust SDK has no refusal fallback middleware.